A local historian has scanned a stack of old newsletters and hopes to turn them into searchable text. He asks whether a PDF plugin for Claude Desktop will recognize the printed words for him.

PDF Tools, listed in the Claude marketplace, does not do that step today. Its local runtime does not currently bundle OCR, the text recognition that converts pictures of words into text. The listing says optional local OCR "remains planned rather than shipped."

The plugin keeps rendering and text recognition distinct: its page and region renders are raster images, not OCR text. It does list scanned documents among the PDF types it works with, and it can render his newsletter pages to PNG for host or model vision. Its text reading, however, draws on existing PDF text layers, so he should not expect a render to supply recognized text.